**The `brand-style` skill**

`brand-style` is a skill in the Claude for Small Business plugin that sets and updates the owner's brand look and output preferences. Every page and document the plugin produces then follows those settings automatically. One way the skill captures a brand is from a website link that the owner pastes into the conversation with Claude.